A developer who matches none of Claude apps gateway's model policies is offered the full model catalog. With per-team billing on Amazon Bedrock, that catalog holds ids mapped to teams' application inference profiles, so the developer could put spend on a team they aren't part of. Because the gateway applies the first matching policy by default, the fix goes last under `managed.policies` in `gateway.yaml`, as a `match: {}` catch-all:

```yaml
    - match: {}
      cli: {availableModels: [claude-opus-4-8, claude-sonnet-4-6], enforceAvailableModels: true}
```